**I've watched governance committees fade out with cancelled meetings and no influence. Does the Model Context Protocol's Governance Working Group track anything like that?**

Two of its twelve-month success criteria (by 2027 Q4, assuming charter approval in November 2026) address those risks. On influence, the MCP Governance Working Group's advisory inputs to Core Maintainers are to be documented in at least 1 contested governance decision. Those inputs are advisory and non-binding, so the criterion asks that they be documented, without requiring that Core Maintainers follow them. On meetings, no session should have been cancelled for lack of an agenda in the preceding 6 months. The alternative way to satisfy that second criterion is a documented cadence change. The group's working session is a monthly standing slot.